# `Managed settings were not approved; exiting without applying them.`

This Claude Code configuration warning describes what happens when an organization's managed settings don't receive approval. Two things follow from the missing approval. Claude Code does not apply the managed settings, and Claude Code exits. The message applies across the CLI, the Desktop app and cloud sessions, since all three wrap the same Claude Code CLI.